Accepted, Widened sample, or Full re-review triggered: these are the three outcomes that can accompany the error rate when clause extractions from Luminance or Kira are quality-checked. Alongside the error rate, the report states how many documents were spot-checked and which trust level applied, that level being read from `~/.claude/plugins/config/claude-for-legal/corporate-legal/CLAUDE.md`. All three fields appear under the `### QA` heading of the summary template in `ai-tool-handoff`, a skill in the corporate-legal plugin of Anthropic's claude-for-legal repository.